**Q: I saved a Snowflake SQL API v2 statement handle two days ago and now fetching it gives a 404. The results just expired, didn't they?**

Yes, that fits. A statement handle is the `statementHandle` identifier that Snowflake returns when you submit SQL, and you use it with `GET /api/v2/statements/{handle}` to fetch results. According to the snowflake-api skill in Anthropic's claude-tag-plugins repository, results are retained for 24 hours. Once that period passes, the `GET` returns `404`. The only way to reproduce the result at that point is to re-run the SQL.